Over 2-4 years is how long many AI laws take to phase in their obligations, and the date enforcement begins often does not match the date a law takes effect. An analysis consequently has to separate duties already live from those still to come. These observations on timing are made by reg-gap-analysis, the skill in Anthropic's ai-governance-legal plugin (anthropics/claude-for-legal) that compares a new AI regulation with a company's governance posture.